A museum's archive team is replacing a hand-rolled agent loop, which tags scanned exhibition records, with Claude Managed Agents. The old loop called the Messages API under legacy zero data retention (Legacy ZDR), so the developer never wrote any cleanup step and doesn't plan one now.

The migration needs that step. Claude Managed Agents is a stateful resource, and Legacy ZDR does not cover it. Its session transcripts persist until you delete them, whatever ZDR arrangement the organization holds for its Messages API traffic. The developer therefore adds transcript deletion to the tagging workflow for sessions that no longer need to be kept. Self-hosted Claude Managed Agents is the exception: in that setup you store the transcripts yourself, so they would sit in storage that the museum manages.